**I'm building a token dashboard for our Claude API calls. Does `usage` only give input and output counts?**

It gives more. In the beta reference example for the Claude Messages API (`POST /v1/messages`), the response's `usage` object contains:

- Token counts: `input_tokens`, `output_tokens` and `output_tokens_details.thinking_tokens`.
- Prompt cache counts: `cache_creation_input_tokens`, `cache_read_input_tokens`, and `cache_creation` with `ephemeral_1h_input_tokens` and `ephemeral_5m_input_tokens`.
- Server tool counts: `server_tool_use` with `web_fetch_requests` and `web_search_requests`.
- Other fields: `iterations`, `fallback_credit`, `inference_geo`, `service_tier` and `speed`.

The example shows `inference_geo` as `"global"` and both `service_tier` and `speed` as `"standard"`. Your dashboard may see `usage.output_tokens` exceed `max_tokens`, because a request that uses server tools can call the model more than once.